"No more than five dollars a run," says the owner of a small travel agency, whose agent compiles fare trends every Friday evening while nobody is watching. The developer's first idea is a watchdog script that kills long sessions.

A scheduled deployment in Claude Managed Agents (beta), which creates a session at every cron firing, takes a spending cap directly. It accepts the same `budget` object as a session. `amount` is a string in cents, so `"500"` is $5, and `USD` is the only currency.

```python
deployment = client.beta.deployments.create(
    name="Friday fare trends",
    agent=agent.id,
    environment_id=environment.id,
    async_tools={"type": "enabled"},
    initial_events=[
        {
            "type": "user.message",
            "content": [{"type": "text", "text": "Review this week's fare trends."}],
        },
    ],
    schedule={
        "type": "cron",
        "expression": "0 20 * * 5",
        "timezone": "America/New_York",
    },
    budget={"type": "limit", "max_list_cost": {"amount": "500", "currency": "USD"}},
)
```

At fire time the cap is copied onto the new session, which then behaves exactly like any budgeted session. The Python SDK adds the `managed-agents-2026-04-01` header itself.